**Q: Can our bootstrap endpoint tell whether it's Word or Outlook asking? I don't want spreadsheet skills showing up in people's mail pane.**

It can. Every bootstrap call from Claude for M365, in a deployment through Bedrock, Vertex AI, Foundry, or an LLM gateway, carries an `X-Claude-User-Agent` header. Its value starts with a prefix for the calling app:

| App | Header value starts with |
| - | - |
| Word | `claude-word` |
| Excel | `claude-excel` |
| PowerPoint | `claude-powerpoint` |
| Outlook | `claude-outlook` |

Match on that prefix and return a different `skills` array of admin-provisioned skills for each app. Splitting the list this way also helps you stay within the add-in's limits, such as keeping only the first 200 skill names from each response.